**From a request to press Tab to the code that presses it**

The block below asks your application to press Tab four times. Nothing happens until your code does it, because the computer use tool in the Claude API (`computer_toolset_20260801`) is executed by the client.

```json
{
  "type": "tool_use",
  "id": "toolu_01Sb4g7TkY9wLu3pX6zM8eQc",
  "name": "key",
  "toolset_name": "computer",
  "input": { "text": "Tab", "repeat": 4 }
}
```

Look at `"name": "key"`, pick the function written for key presses, and pass it the `input` object. Such functions are action handlers. Every action type Claude might request needs one, including `screenshot`, `left_click` and `type`.